**Questions and answers: why Claude Code telemetry stays on the Claude apps gateway relay**

Sessions signed in to the Claude apps gateway through `/login` normally export telemetry to the gateway, which relays it. Setting `OTEL_EXPORTER_OTLP_ENDPOINT` to a collector's `https://` base URL in a managed policy's `env` block sends it directly instead. Claude Code checks the endpoint first and keeps a signal (metrics, logs, or traces) on the relay when a check fails.

*Only some machines export directly. Why?*
Direct export needs Claude Code v2.1.265 or later on each developer's machine. Earlier versions use the relay.

*We set the variable in our MDM profile. Does that count?*
No. The endpoint has to come from the gateway itself. Setting it in an MDM profile or a local `managed-settings.json` leaves exports on the relay.

*One developer on a current version is still relayed. What differs?*
Look for `otelHeadersHelper`. If any settings source sets it, whether the administrator's or the developer's, the check fails.

*Is plain HTTP accepted?*
Only to a loopback address. Every other URL must use `https://`.

*Can the URL carry a query string?*
No. It must resolve to a path ending in `/v1/<signal>` with no query or fragment. For a base URL such as `https://otel-collector.example.com:4318`, Claude Code appends `/v1/metrics`, `/v1/logs`, or `/v1/traces` itself.

*Why is `OTEL_EXPORTER_OTLP_METRICS_ENDPOINT` ignored?*
A per-signal variable is used as written, so it needs the full path, such as `https://otel-collector.example.com:4318/v1/metrics`.

*What if the endpoint is the gateway's host?*
It keeps the relay path and its session token.